# Tracing one string through an Inference hooks transcript

Imagine a report that contains the marker `DRAFT-ONLY`, and an AI security server whose policy looks for it. Inference hooks, available to Claude Enterprise organizations, can deliver that string by several routes, and by some routes not at all.

**Route 1: an attachment.** The prompt frame holds an `attachment` block with `file_name`, `media_type`, `size_bytes` and `text`. The `text` field carries extracted document text, an audio transcript or link metadata, when available. The marker would be found there. Raw bytes are never part of a prompt frame.

**Route 2: a picture of the page.** An image arrives as an `attachment` block with `file_name` and `text` set to `null`, so there is no text to search.

**Route 3: message text or tool output.** Document text can also come in a `text` block or a `tool_result` block, which is why a scanner must read all three block types. If Claude was given only the attachment's file path, the transcript contains just what tools returned from the file, which may or may not include the marker.

**Route 4: late async output.** The API can add short text for Claude, such as a header in a result or a prefix on each line of late async tool output. A pattern like `^DRAFT-ONLY`, or one that spans lines, can miss it. Searching inside the line is safer.

**Never delivered.** A marker in a system prompt, a tool definition or Claude's hidden reasoning doesn't reach the transcript. Only a file frame can hold a file's bytes.